Reviewing a junior colleague's pull request, a mobile team lead at a fitness company notices that the iPhone code enters the video class first and does its setup afterward. She wants a reference ordering to cite in her review comment.

The Zoom plugin for Claude (`partner-built/zoom-plugin` in anthropics/knowledge-work-plugins) includes a Swift join example for the Zoom Video SDK on iOS, and it completes two setup steps before joining. It initializes the SDK with `initParams`, then assigns the current object as the SDK's delegate, and only then calls `videoSDK.joinSession`:

```swift
try videoSDK.initialize(with: initParams)
videoSDK.delegate = self

try videoSDK.joinSession(
  sessionName: sessionName,
  userName: userName,
  token: token
)
```

Both `initialize(with:)` and `joinSession` are marked with `try`, while the delegate is set by plain assignment. The `token` value comes from a fetch made at the start of the function, before initialization.